Secondary sidebar support came to the Claude Code VS Code extension in Claude Code 2.0.56, released December 2, 2025. It let Claude Code be displayed in VS Code's right sidebar while the file explorer stayed on the left. Two conditions applied: VS Code 1.97 or later, and the sidebar set as Preferred Location in the config.